Dana maintains an internal payments API and wrote one long instruction file so that Claude Code would know how to call it. The file now holds the full endpoint list, dozens of sample requests and a pasted Python helper, and all of it fills the context each time it runs.

A Claude Code skill can be a directory of several files. Only `SKILL.md` is required, and it should carry the overview and navigation. Dana can move the rest into supporting files beside it:

```text
my-skill/
├── SKILL.md
├── reference.md
├── examples.md
└── scripts/
    └── helper.py
```

The detailed API docs go in `reference.md`, the sample requests go in `examples.md`, and the helper becomes `scripts/helper.py`. Large reference docs, API specifications and example collections then stay out of context until Claude needs them.